**Glossary for client code that reads Claude Managed Agents events**

**`processed_at`.** A field on stream events that holds an ISO 8601 timestamp of when the event finished processing. On a client-sent `user.message` or `user.interrupt` it is `null` while the event waits its turn.

**Queued event.** A `user.message` or `user.interrupt` that is still behind earlier events and so has `processed_at` equal to `null`. A reconnecting client that meets one in the `events.list()` history passes over it, because the live stream delivers it after processing. In TypeScript: `if (!event.processed_at) continue`.

**Live preview.** An entry on the live stream that has no `id`. The live loop of a reconnect skips it with `if (!('id' in event)) continue`. This is a different filter from the one in the history loop, which looks at `processed_at`.

**`session.status_idle`.** An event that reports the session going idle and carries a `stop_reason`. Its type alone does not tell a reader to quit.

**`requires_action`.** The one value of `stop_reason.type` on an idle event for which the client keeps reading the stream. Any other stop reason type on an idle event ends the read.

**`session.status_terminated`.** An event that ends the read unconditionally.

**Terminal checks.** The pair of tests that follow from the three entries above:

```ts
if (event.type === 'session.status_terminated') break
if (event.type === 'session.status_idle' && event.stop_reason.type !== 'requires_action') break
```

**End of turn.** A conclusion drawn from the `stop_reason` of the latest idle event. A session status of `idle` is insufficient evidence, since a session can be idle while its turn is unfinished.